**I was going to throw together a small HTML page so my team can browse our Claude eval inputs. Harmless, since it's internal?**

Being internal doesn't make it safe. Eval inputs for a Claude app come from transcripts, support tickets and logs, so their text is untrusted. Interpolating that text into HTML you wrote yourself is how a `<script>` in a support ticket ends up running in the reviewer's browser. Avoid the ad-hoc page. One safe choice is a markdown file with each input in a fenced block whose fence is longer than any backtick run in the text. The other is the report builder in the `/claude-api build-eval` workflow, which produces `report.html` and escapes, sanitizes and sandboxes case text.